**How prompt length affects price on the Claude API**

Most current Claude models charge one per-token rate no matter how long the prompt is. Claude 4.6 and later models, with the exception of Claude Haiku 5.5, include the full 1M token context window at standard pricing, and Claude Mythos Preview does too. On these models, a 900k-token request is billed at the same rate per token as a 9k-token request. The longer request costs more only because it contains more tokens.

Discounts on these models also hold across the whole window. Prompt caching (reusing previously processed parts of a prompt) and batch processing (asynchronous requests through the Batch API) both apply at their standard rates, however much of the 1M tokens is used.

Claude Haiku 5.5 follows a different rule, because it is priced by prompt length. A request whose prompt is over 100,000 tokens pays a higher set of prices. Prompt length here means all of the request's input tokens, including tokens read from the cache and tokens written to it.

Two consequences follow for Claude Haiku 5.5. First, a cache hit does not exempt a request: once the prompt is over 100,000 tokens, the higher prices apply even if part of it came from the cache. Second, each request is priced on its own, so earlier requests keep the prices they were billed at when a later one crosses the threshold.

To see where a prompt will fall before sending it, use token counting on the Claude API. It estimates a request's input tokens, including the tools that the request defines.